A recruiter at a biotech startup mistyped a new scientist's email address, and the company's onboarding tool has already invited that address to its Claude Enterprise organization. The tool's developer goes looking for a way to edit the invitation.

In the Admin API, the fix is replacement. To change the email address or role on a pending invitation, you withdraw it and create another. The developer builds a "correct invitation" button with two steps:

1. Call `DELETE /v1/organizations/invites/{invite_id}` to withdraw the mistaken invite.
2. Call `POST /v1/organizations/invites` to create the corrected one, which sends an invitation email.

Both calls need an Enterprise Admin API key with the `write:members` scope.

Withdrawal works only while the invite is `pending`, meaning the recipient has not accepted and its `expires_at` has not passed. The button should be hidden for invites that read `accepted` or `expired`.